**Q: I've always figured a working reference implementation is the proof an MCP proposal needs. What does a conformance test add?**

They answer different questions. In the reasoning of SEP-2484 (created 2026-03-27), a reference implementation shows that a Model Context Protocol feature is buildable, but it represents just one valid reading. A conformance test states what all implementations have to do, expressing the normative requirements as executable assertions. Someone maintaining a Rust SDK learns little about their own correctness from a TypeScript reference implementation, whereas a conformance test gives them a precise target to run. Where it fails to settle the matter, the disagreement exposes an ambiguity in the spec. The reference implementation still has a role, since the scenario must pass against it.